**The domain is allowed, so why is one more condition in play?**

*I added our docs site to the `web_fetch` domain list and the Console permits fetching. Doesn't that open every page on the site?*

Not by itself. In Claude Managed Agents (beta), `web_fetch` opens a URL only if that URL has already appeared in the session. An address on your docs site that has never come up in the session stays closed, whatever the domain list says.

This rule is added to the other limits and does not replace them. The tool's domain list and your organization's web search and web fetch settings in the Claude Console still apply, and in a `limited` cloud environment the environment's allowed hosts apply as well.